**Q: I'm guessing the Freshservice plugin for Claude is read-only, so I'd still have to switch over to Freshservice to open or edit a ticket. Right?**

No, it goes beyond reading. According to its Claude marketplace listing, the Freshservice plugin lets you browse, create and update tickets, incidents and service requests in Freshservice without leaving your Claude conversation. Browsing covers the reading side, while creating and updating are write actions. The plugin's tool list reflects this: alongside `fetchTicket` and `fetchTickets` it includes `createTicket` and `updateTicket`. If a colleague reports a problem while you're talking with Claude, the listing's description means you could log it as a ticket from that same conversation.